**Finding a launch demo by model**

Someone looking for a demo from a particular model launch starts with the model and then picks the demo by name, because the Anthropic DevRel team groups its launch demos in that order. All demos for one model sit together in that model's folder, each in a subfolder of its own. In the GitHub repository anthropics/claude-code-playground, this arrangement is written as the following pattern:

```
launch-demos/<model>/<demo-name>/
```